Claude Max and Ultra subscribers claim their included Claude API credits on claude.ai. The subscriber goes to **Settings > Billing**, finds the **API credits** section, and selects the Claude Console organization that should receive the credits. Linking the organization is how the program terms are accepted. In that Console organization, the subscriber must have the Admin or Billing role.